**`isAllowed(url)`: the boolean behind the sample policy**

`isAllowed(url)` (`is_allowed(url)` in Python) holds the rules of the example URL policy for Claude's beta browser toolset. It returns true for `about:blank`; any other URL needs `http` or `https` plus a host that equals a listed name or is a subdomain of one. It is not production grade.

```typescript
const ALLOWED_HOSTS = ["example.com", "iana.org"];
const SCHEME_PREFIX = /^[a-z][a-z0-9+.-]*:/i;

function isAllowed(url: string): boolean {
  if (url.toLowerCase() === "about:blank") {
    return true;
  }
  const withScheme = SCHEME_PREFIX.test(url) ? url : `https://${url}`;
  const parsed = URL.parse(withScheme.replaceAll("\\", "/"));
  const host = parsed?.hostname ?? "";
  const listed = ALLOWED_HOSTS.some((name) => host === name || host.endsWith(`.${name}`));
  return (parsed?.protocol === "http:" || parsed?.protocol === "https:") && listed;
}
```